The finance lead at a translation service wants to approve, ahead of time, every per-token rate that a customer job might incur. The engineer on the project lets refused requests move to another model and has to say exactly which rates could show up.

Server-side fallback, the beta Claude API feature (header `server-side-fallback-2026-07-01`) behind those retries, bills each attempt at the prices of the model that ran it. Knowing the possible rates therefore means knowing the possible models. The engineer names the models as a list in the request's `fallbacks` field, and that list tells him in advance which prices can apply. He can hand finance the rates for the first model and for each listed one.

The tradeoff is upkeep. Once he names the models, keeping the list current is his own job, so he adds a review of it to the team's maintenance routine.